**I already have a finalizer that frees the native objects in my C++/CLI wrapper. What belongs in the destructor?**

Very little, if you follow the `IDisposable` pattern in the Zoom plugin's UI Integration Guide for Zoom Video SDK Windows. The destructor, which `Dispose()` or a `using` statement calls, first checks a `bool` member named `m_disposed`. If the object hasn't been disposed, it runs the finalizer's cleanup logic by calling `this->!ManagedWrapper()`, sets the flag to true, and calls `GC::SuppressFinalize(this)` because the finalizer is no longer needed.

```cpp
~ManagedWrapper() {
    if (!m_disposed) {
        this->!ManagedWrapper();  // Call finalizer logic
        m_disposed = true;
        GC::SuppressFinalize(this);  // No need for finalizer now
    }
}
```